A support engineer is investigating an odd answer from Claude Code. Her logs show several request attempts close together and one response, and she has been matching them by timestamp, which leaves her unsure which attempt produced the answer.

Claude Code v2.1.274 or later provides an exact link. When `OTEL_LOG_RAW_API_BODIES` is set, Claude Code logs the OpenTelemetry event `claude_code.api_request_body` for request attempts and `claude_code.api_response_body` for successful responses. The request event has `request_body_id`, a UUID that identifies that attempt's request body. The response event for the attempt that succeeds carries the same value.

She copies `request_body_id` from the response event and searches the request events for it. The match is the exact request behind that response, readable in `body` for inline mode or through `body_ref` for file mode. Earlier versions don't have the attribute, so those machines need an update first.